**From wish list to upload: specifying a plugin for a data team**

A data team in a Claude Enterprise organization wrote down six wishes. One plugin, a package that extends Claude for the organization's members, can cover them all, since a plugin holds any combination of components.

1. *"Claude should follow our SQL conventions whenever it writes queries."* Use a skill: instructions and files that Claude loads when the task calls for them.
2. *"We want to trigger the weekly summary prompt ourselves."* Use a command. It is a saved prompt, so a member runs one named `weekly-summary` by typing `/weekly-summary`.
3. *"Schema checking should have separate instructions."* Use an agent, a helper assistant to which Claude can hand part of a task.
4. *"Something should run every time, before Claude uses a tool."* Use a hook, which runs automatically when an event occurs in a session.
5. *"Claude needs the tables in our warehouse."* Use an MCP server, a Model Context Protocol connection to tools and data in another system.
6. *"Claude should be able to run our linter."* Use a CLI, a command-line program that the plugin lets Claude run.

To deliver the package, the team's pipeline calls the Plugins API with an Enterprise Admin API key that has `write:plugins`:

```
POST /v1/organizations/plugins
```

If the request names no marketplace (a container of plugins), the plugin lands in the library marketplace. That marketplace belongs to the organization, has the source `manual` and is created by the first upload to it.

Later builds need some planning. With content scanning on, a version uploaded through the API to an organization-owned plugin that is not pinned to a version is normally served immediately. Analysts can then lose the plugin for the duration of the scan, and after it if the scan fails.